One teacher of newcomers to English needs a translated worksheet, an easier and a harder version, and a diagram to show on the classroom projector. She asks where all these extras would end up alongside the main lesson.

Anthropic's k12-lesson-plan-creation skill (repository anthropics/k12-teacher-skills) uses one Design canvas per lesson, organized into canvas pages that hold artboards, each artboard being one printed US-Letter sheet. According to its guide claude-artifact.md, tiers, translations or an extra printable go on their own page of that same canvas as another series of artboards. Her translation and leveled versions would therefore stay in the lesson's canvas rather than a separate one. A graphic the teacher projects is handled differently: it goes instead on its own Design canvas page, named "Teacher figures".